Priyanka maintains a command-line deployment tool and has written a Claude Code plugin that teaches Claude how to drive it. So far she has pasted setup steps into support threads, and half her users never find them.

The fix is to publish the plugin in a marketplace, a JSON catalog that lists plugins and where to fetch each one, and let her tool's own installer handle discovery. A developer who maintains a CLI or SDK can have the installer or its post-install message either run or print the two commands a user needs, in this order:

```bash
claude plugin marketplace add <source>
claude plugin install <name>@<marketplace>
```

The first command registers her marketplace with the user's Claude Code, and the second installs the plugin from it by name. Everyone who installs her CLI now meets the plugin during setup.